# How to Run "Exploring AI's Impact on Your Curriculum" with Claude

"Exploring AI's Impact on Your Curriculum" is the exercise in the Claude Academy lesson "AI's impact and your discipline", part of the course on teaching AI Fluency. You hold a conversation with Claude to analyze systematically how AI affects your discipline and to articulate your position on it. The estimated time is 10 minutes. That figure is just a reference, so take the time you need for a meaningful conversation.

## Set up the conversation

1. Start a conversation with Claude, or continue one from an earlier lesson in the course.
2. Give Claude the transcripts from the course.
3. Describe your teaching and disciplinary context, and explain that you are analyzing AI's impact on your specific discipline.
4. Tell Claude that you will be creating a position paper, a document that articulates your perspective on these changes.

## Map what is being automated

5. Explore which routine tasks in your field AI automates today and which it may likely automate soon.
6. Discuss how those automations may change the weight of foundational concepts, making some more important for students and others less important.

## Turn to the human side

7. Identify the human skills that become even more crucial as AI handles routine work.
8. Consider where collaboration between humans and AI could add the most value in your field.
9. Discuss the new competencies students need to work effectively with AI in your discipline.

An opening message for steps 2 to 4 might read: "Here are the course transcripts. I teach second-year accounting and am analyzing AI's impact on my discipline. I will be creating a position paper that sets out my perspective on these changes."